Midway through the term, a teacher at an online school retags a long lesson-planning chat from the science code to the math code, and a colleague moves a Cowork session into a claude.ai project. The developer of the school's spending portal wonders whether last month's departmental totals must now be rebuilt.

In Usage and Cost Analytics API reports with chat and session tags, which label work outside projects, earlier usage keeps the value it had. Changing the tag later doesn't rewrite it, and neither does moving the chat or session into or out of a project. The lesson-planning usage from before the retag stays with science.

One exception concerns moves: some older usage doesn't follow this rule after a chat or session is moved, so the portal shouldn't treat every historical total as fixed. The reports are a beta feature for eligible Claude Enterprise organizations.